**ARM64 source installs and explicit batch paths**

Consider a source install of the Python Claude Agent SDK on ARM64 Windows, where the npm shim is the sole `claude` on `PATH`. With no bundled `claude.exe` and no native one, the SDK is left with a batch file. A developer can create the same outcome directly by giving `ClaudeAgentOptions(cli_path=...)` a `.cmd` or `.bat` file like `claude.cmd`. These are the two situations that produce the `CLIConnectionError` reading `Refusing to execute batch script`.